**Bypass permissions mode and action review**

Bypass permissions mode changes how Claude's actions are reviewed in the built-in browser of Claude Desktop on third-party (3P). Where Auto mode is available, its safety classifier reviews actions such as clicks, drags, and typing on a site and can block them. In bypass permissions mode in version 20.24353.0 or later, those actions run without a review, and the app doesn't ask for the user's approval in its place, even where Auto mode is turned off. Earlier versions stop reviewing these actions when Claude Code's built-in safety check ends. Setting `disableBypassPermissionsMode` to `true` removes the mode.